Mei coordinates a team of game writers who share a Claude Console organization, and she is its Admin. So far she has relied on a pinned chat message telling everyone whether they should click thumbs up or thumbs down. New hires keep missing the message.

Claude Console has a setting that replaces her reminder. An Admin can manage whether organization members are able to submit thumbs up / thumbs down feedback to Anthropic, and the procedure is short:

1. Go to the Data retention page at platform.claude.com/settings/privacy.
2. Find Usage data and feedback.
3. Toggle the feedback switch on or off.

Because the switch manages feedback for the Console organization, Mei sets the rule in one place and no longer depends on each writer reading her note.